**`"type": "custom"` entries in `tools`**

`"type": "custom"` declares a tool that your application runs for a Claude Managed Agents (beta) agent. The entry carries a `name`, a `description` and an `input_schema`. Since your application makes the call to your own API, it keeps the API key, and the agent needs no credential and no `bash`. The default policy, `always_allow`, passes every call to your application without a check. It suits `lookup_order` because the tool only reads and the application checks its calls, confirming that the order belongs to the ticket's sender. In Python:

```python
{
    "type": "custom",
    "name": "lookup_order",
    "description": "Look up one order by its ID. Returns the status, the items, and the delivery date.",
    "input_schema": {
        "type": "object",
        "properties": {"order_id": {"type": "string"}},
        "required": ["order_id"],
    },
}
```